Keeping a narrow focus instead of agreeing to everything was the discipline one product team set for itself as its AI agent started reaching paying users. That team works at Rocket Money, the personal finance app, and the agent is Rowan, built on Claude and operated over text message. The statement is the team's own, as reported in Anthropic's Rocket Money case study.